Keiko has just joined the platform team at a publishing house, and her first ticket reads: "find out how we take someone off a workspace programmatically." She has been browsing the Claude API reference and is not sure which part covers people and their access.

The operation she needs is Delete Workspace Member, and the Claude API reference files it in the beta part, under organization, then workspaces, then members. The address of the reference page follows the same order: `https://platform.claude.com/docs/en/api/beta/organization/workspaces/members/remove`. Because it is listed with the beta endpoints, Keiko marks it as beta in her ticket notes.

The request path mirrors that nesting of organization, workspace and member: `DELETE /v1/organizations/workspaces/{workspace_id}/members/{user_id}`. Knowing the hierarchy, she can tell her team both where the operation is described and which URL their script has to call.